**Offline access turned on late**

**Offline access** lets a Linked billing app (Claude Platform, beta) ask customers for refresh tokens, and it doesn't reach back to existing links. If you enable it after customers have linked, each of those customers must approve again before your app has a refresh token for them. There is no need to unlink anyone first. Turn the setting on before your customers link, and the repeat approval isn't required.